After a cost-cutting change, the patch-writing bot at a language-learning app began failing noticeably more of its tasks. The change had moved Claude Sonnet 5.5 one step down in how hard it works.

That setting is effort on Claude Platform, and the default for Claude Sonnet 5.5 is `high`. Anthropic's internal agentic-coding benchmark, run on September 24, 2026 with one attempt per task, shows a steep drop at `medium`: 62.7% for $0.16 USD per attempt. That is about 15 points lower than at `high` (77.8% for $0.33), for about 48% of the cost per attempt.

Lower effort is a tradeoff that suits workloads whose quality is already fine. If the failures are unacceptable, the team should return Claude Sonnet 5.5 to `high` and cut spend with prompt caching and token trimming, which leave quality untouched.